**Q: I've integrated with Zoom for years but never touched H.323/SIP devices. How are the classic scopes split for those?**

Three classic OAuth scopes cover them, according to the reference in the Zoom plugin for Claude (anthropics/knowledge-work-plugins). `h323:read:admin` views all users' H.323 devices and has one API, List all H.323/SIP devices. `h323:write:admin` views and manages all users' H.323 devices through Create a H.323/SIP device, Update a H.323/SIP device and Delete a H.323/SIP device. Note that the List API is not among its associated APIs, even though its description begins with "View and manage". `h323:master` views and manages a sub account's H.323 devices and lists all four APIs: List, Create, Update and Delete.